Last month Sofia, a mobile developer, switched accounts in Claude Code and clicked through a prompt so she could finish one old conversation. Since then she has reopened several other conversations begun under her earlier login, and nothing has asked her to confirm. She wants the question back.

The prompt was the "This session belongs to another account" dialog, which appears when the sign-in changed after a conversation started. Sofia selected **Continue, and don't ask again**. That choice reaches beyond the one conversation: her other sessions from the original sign-in can also share their history with her current account, with no dialog. The history includes files Claude read.

To see the dialog again, she opens `~/.claude.json` and removes the `approvedAccountMoves` key.